Eager input streaming (fine-grained tool streaming) on the Claude API lets an application show a user-defined tool's input while the model is writing it, and it comes with two cautions. First, the input can arrive as invalid JSON, which the application has to account for before it runs the tool. Second, anything shown early should be limited to actions that can be undone.